For Managed Agents, Claude Platform on AWS mirrors the Claude API in its coverage of classifier refusals, which arise when a safety classifier declines a request. The feature is in beta on both platforms, and both name the same nine models: Claude Fable 5.2, 5.1 and 5, Claude Opus 5.6, 5.5 and 5, Claude Sonnet 5.6 and 5.5, and Claude Haiku 5.5. The Claude Mythos family has no entry under Managed Agents on either platform.